**`/compact`**

`/compact` is the built-in Claude Code command that triggers compaction, the summarization of your conversation, manually. It can be run alone or followed by an optional focus:

```
/compact
/compact focus on the API changes
```

Instructions that were given only in conversation may not survive the compaction, while project-root CLAUDE.md and auto memory do.